A research engineer at a university lab keeps her datasets on a Linux server down the hall and wants Claude to work on that machine from her laptop. Before the lab's IT officer approves it, he asks what software actually opens the connection to the server.

The feature she needs is an SSH remote session in Claude Desktop. Claude Desktop reaches the session's host in one of two ways. It can run the device's OpenSSH client, meaning the `ssh` program installed on the laptop, or it can use its own built-in SSH client, which the app also calls the built-in library. On macOS and Linux the device's OpenSSH client is the default, while on Windows the default depends on the host. An administrator who wants one client for every host sets `sshTransport`, available in Claude Desktop 1.52386.0 or later.